"How do I know this request really came from Zoom and isn't an old one sent again?" a junior backend developer asks her team lead while wiring up a receiver for meeting events.

The Zoom plugin's webhooks runbook, in Anthropic's knowledge-work-plugins repository, points to two request headers. The first, `x-zm-signature`, carries the signature, and it must be verified against the raw request body. The second, `x-zm-request-timestamp`, carries the request's timestamp. The receiver should use it and reject requests whose timestamp is stale.

Her handler therefore needs to keep the body exactly as received, read both headers, turn away stale requests and check the signature. The timestamp also goes into the signed material: the runbook's formula builds the payload as `"v0:" + x-zm-request-timestamp + ":" + raw_body` before hashing it with the webhook secret.